# Worked Example: Following a Zoom QSS Event to a Dashboard

Suppose a Zoom meeting has 10 participants and lasts 30 minutes, on an account with Quality of Service Subscription (QSS). QSS sends its data as webhook events, about one per minute per participant, so this meeting would produce around 300 events. The data is kept for 7 days and reachable via the Webhook Logs API.

Each event reaches a handler such as the JavaScript example in the QSS monitoring use case of the partner-built Zoom plugin for Claude:

```javascript
app.post('/webhook', (req, res) => {
  const { event, payload } = req.body;
  
  if (event.startsWith('qss.')) {
    // Process QSS data
    const { meeting_id, participant_id, metrics } = payload;
    
    // Send to your monitoring dashboard
    dashboard.ingest({
      meetingId: meeting_id,
      participantId: participant_id,
      bitrate: metrics.bitrate,
      latency: metrics.latency,
      jitter: metrics.jitter,
      packetLoss: metrics.packet_loss
    });
  }
  
  res.status(200).send();
});
```

First, `event` and `payload` are read from `req.body`. The test `event.startsWith('qss.')` lets only QSS events through. The meeting ID, participant ID and `metrics` object come out of the payload, and four values go to the dashboard: `metrics.bitrate`, `metrics.latency`, `metrics.jitter` and `metrics.packet_loss`. The reply `res.status(200).send()` sits outside the `if` block, so non-QSS events get it too.

Those four values are bitrate (data transfer rate), latency (network delay), jitter (how much latency varies) and packet loss (data packets lost). QSS provides three further quality metrics that this example does not forward: video resolution, frame rate in video FPS, and CPU usage on the client.

As for the destination, the use case says QSS data can be integrated with a custom dashboard, Grafana, Datadog, Splunk or ITSM tools.